**Code review: summarizing usage report rows in Python**

The function below processes one parsed page from the legacy Claude Enterprise endpoint `GET /v1/organizations/analytics/usage_report` (API key scope `read:analytics`; new work belongs on `GET /v1/organizations/analytics/usage`). The request was grouped by `product` and `model`.

```python
def summarize(page, totals):
    for bucket in page["data"]:
        for row in bucket["results"]:
            key = row["product"].lower() + "/" + row["model"]
            t = totals.setdefault(key, {"input": 0, "http_calls": 0})
            t["input"] += row["uncached_input_tokens"]
            t["http_calls"] += row["requests"]
```

**Null keys.** Grouping does not guarantee a value. `product` can be null when usage can't be attributed to a known surface, and some unattributed usage arrives as "other". `model` can be null when usage or cost isn't attributed to a specific model, such as code execution or some flat fees. Building `key` fails in both null cases. The same care applies to later groupings: `context_window` (`0-200k` or `200k-1M`) is null on rows with no context-window tier, such as code execution, and `inference_geo` (`global` or `us`) is null when the region is unset, the rows that `inference_geos[]=not_available` matches.

**`requests` handling.** The field is a number or null, so guard the addition. The name `http_calls` also misleads: `requests` counts API requests in the row's scope, but for sandbox and code-execution events it counts execution spans, and those rows surface with `product: null`.

**Missing metrics.** The `input` total reads only `uncached_input_tokens`. Each row also reports `cache_creation` (input tokens for cache creation), `cache_read_input_tokens`, `output_tokens` and `server_tool_use.web_search_requests`.

**Spelling.** Any label table should copy `product` values exactly. `claude-tag` (Claude Tag, in Slack) has a hyphen, unlike `claude_code`, `office_agent`, `claude_in_chrome`, `claude_design`, `chat_cowork_unified`, `claude_meetings` and `cc_security_autopatch`; `chat`, `cowork` and `science` are single words.